# Code Review: A Dream Cleanup Script for Claude Platform on AWS

The script under review archives dreams, the asynchronous Claude API jobs that reorganize a memory store, so that they leave the default list of dreams.

```bash
for DREAM_ID in $DREAM_IDS; do
  curl https://aws-external-anthropic.$AWS_REGION.api.aws/v1/dreams/$DREAM_ID/archive \
      -X POST \
      -H 'anthropic-version: 2026-10-21' \
      -H 'anthropic-beta: dreaming-2026-04-21' \
      --aws-sigv4 "aws:amz:$AWS_REGION:aws-external-anthropic" \
      --user "$AWS_ACCESS_KEY_ID:$AWS_SECRET_ACCESS_KEY" \
      -H "x-amz-security-token: $AWS_SESSION_TOKEN" \
      -H "anthropic-workspace-id: $ANTHROPIC_AWS_WORKSPACE_ID"
done
```

**Authentication: approved.** On Claude Platform on AWS the request is signed with SigV4. The region appears in both the host name and the `--aws-sigv4` value, the access key and secret go to `--user`, the session token goes in `x-amz-security-token`, and the workspace goes in `anthropic-workspace-id`.

**Reruns: approved.** The author asked whether the script must track which IDs it has already handled. It does not need to, because archiving a dream that is already archived simply returns that dream unchanged.

**Status handling: change requested.** The loop never checks whether a dream is still active. Any `pending` or `running` dream in `DREAM_IDS` comes back as a 400 error and stays unarchived. The script should either skip those dreams or cancel them first, and it should report failed calls.

**Input list: change requested.** Archiving cannot be reversed, so the script should print the list for confirmation before the loop starts.

**Stability: comment requested.** Add a note that the Dreams API is in research preview. Its request and response shapes are volatile, and the deprecation period that protects stable endpoints does not apply, so this script may need revision when they change.